# Briefing: The Security Model of srt-proxy

**Subject.** `srt-proxy` (also `srt proxy`) is the standalone HTTP proxy of Anthropic's Sandbox Runtime. An embedding host runs the workload elsewhere and points its traffic at the proxy, and a separate process, the decider, must allow each request before it goes out.

**Other local processes.** The proxy accepts only on the socket the host handed in, and TLS termination opens nothing more. The TLS for a CONNECT tunnel runs inside the proxy's process, on that tunnel's own socket. The decrypted connection is passed to an HTTP server that never listens. As a result, no other process on the host can connect to a tunnel or reach its decider, credentials or TLS state.

**The client's view of the network.** Three restrictions keep requests visible to the decider:
- There are no opaque tunnels. Every CONNECT is TLS-terminated, so the decider sees every request.
- Names are pinned. Both the Host header and the TLS server name must name the CONNECT target.
- Spellings are refused, not normalized. Non-ASCII hosts and unusual request targets are turned away before the decider is asked.

**What the upstream receives.** Request trailers and hop-by-hop headers, however they are spelled, never arrive upstream. If the decider places a credential on a request, the proxy first removes the credential headers the client sent (`authorization`, `proxy-authorization`, `cookie`, `x-api-key`, in any spelling).

**What a refusal costs.** Name resolution and connection to an upstream wait for an allow. A denied, refused, timed-out or malformed request produces neither a DNS query nor a connection from the host.